An engineering manager who wants a record of what actually shipped can have one built from merged pull requests, with a prompt such as "Build an artifact of what merged on my team this week from the PRs, grouped by project." An SRE or on-call engineer can instead keep an incident page that expands while the investigation runs and ends up as the postmortem. Anthropic suggested both on June 18, 2026 as uses for artifacts, the shareable web pages built by Claude Code.